# Troubleshooting: the workshop agent hedges instead of citing facts

**Applies to:** the guided demo in Anthropic's agent-sdk-workshop repository (Python Claude Agent SDK, model `claude-sonnet-4-6`).

**Symptom.** You run `./workshop demo` from the repo root (or `python 01-guided-demo/agent.py`) and press Enter to get the default briefing on Tinplate Merchant Systems, a fictional company. The text reads well, yet it is vague, likely wrong, or padded with caveats such as "as of my training data". Asking "what was their Q4 revenue specifically?" produces no confident figure.

**Cause.** This is the expected Stage 0 baseline. All three boolean switches in `config.py` start as `False`, so the agent has a system prompt but no tools. It knows how to structure a briefing and has no means of looking up anything to put in it.

**Fix.** Edit `config.py`, the only file the demo asks you to change, and run the demo again with the same request:

```python
ENABLE_TOOLS = True
```

**What the switch changes.** Two `ClaudeAgentOptions` settings get filled in. `mcp_servers` maps a server name to a bundle of tools, and `allowed_tools` lists the tool names:

```python
mcp_servers={"research": research_server},
allowed_tools=[
    "mcp__research__search_company_news",
    "mcp__research__get_company_financials",
    "mcp__research__get_recent_press_releases",
    "mcp__research__get_competitive_landscape",
],
```

Custom tools in your own Agent SDK application are wired in through the same two settings.

**How to confirm.** Yellow `→ calling ...` lines appear in the output, and the Stage 1 briefing contains cited dates, dollar figures and recent product launches. For a follow-up that needs cross-referencing, the agent calls its tools again.